Sequences, call lists and CRM exports that come out of a seller's account monitoring are handed to the contact-actions skill. One case that triggers this handoff is several contacts showing the same signal, where the suggested next step is enrolling them or pushing them to a call list. The suggestion and the routing both come from the watchlist skill in the Common Room plugin.